The usage chart for a company's employee-handbook bot plots one number per call, and it has fallen to roughly the length of the question. The handbook is long, so the developer worries that it is no longer reaching the model.

The handbook is still there. It sits in a system message marked with `"cache_control": {"type": "ephemeral"}`, and Claude API prompt caching reports cached tokens separately from the `input_tokens` value on the chart. Once a first request has written the cache, subsequent requests within the cache lifetime (5 minutes by default) show this `usage`:

- `input_tokens`: the user message alone
- `cache_creation_input_tokens`: 0, since nothing new is written
- `cache_read_input_tokens`: the token count of the entire cached system message

Adding `cache_read_input_tokens` to the chart makes the handbook visible again and confirms that follow-up questions are hitting the cache.